# Lab exercise: guard a Claude API chat loop against cache regressions (Python)

**Goal.** Build standing checks for prompt caching, the reuse of an unchanged prompt prefix across requests. Caching seldom fails on the day it is written. It usually breaks later, when someone adds a dynamic system-prompt field, a history-rewriting feature, or a tool list whose order is no longer deterministic. Every request then misses, possibly for months before anyone notices.

**Setup.** `build_request` and `send` stand for your own functions: the first assembles a request with caching enabled, and the second sends it and returns the SDK response.

```python
def test_repeat_request_hits_cache():
    send(build_request("Hello"))
    second = send(build_request("Hello"))
    assert second.usage.cache_read_input_tokens > 0

def log_turn(response):
    u = response.usage
    print(u.cache_read_input_tokens,
          u.cache_creation_input_tokens,
          u.input_tokens)
```

**Task 1.** Add the test to the integration suite so that it runs whenever prompt-assembly code changes. An automated assertion or usage monitoring is preferable to checking once at setup.

**Task 2.** Call `log_turn` after each of several conversation turns. A healthy loop prints a first number that covers the whole prior prefix and rises every turn. The second is roughly the last assistant reply plus the new input, small relative to the conversation. The third is only the tail after the last cache breakpoint.

**Task 3.** Put a timestamp at the top of the system prompt and rerun the test to see the assertion catch the miss.

**Other languages.** TypeScript, Ruby and Rust use the same `response.usage.cache_read_input_tokens` path as Python. PHP uses `$message->usage->cacheReadInputTokens`, Go and C# use `resp.Usage.CacheReadInputTokens`, and Java uses `.usage().cacheReadInputTokens()`.